# How to set up LlamaIndex with Claude Opus 5.5 in Python

These steps follow the Claude Cookbook recipe "SubQuestionQueryEngine" (published March 1, 2024). They prepare a Python notebook so that LlamaIndex uses Claude to write answers and a Hugging Face model to produce embeddings.

**1. Install three packages.** One is LlamaIndex itself, one is its Anthropic LLM integration, and one is its Hugging Face embeddings integration.

```python
%pip install llama-index
%pip install llama-index-llms-anthropic
%pip install llama-index-embeddings-huggingface
```

**2. Provide your Claude API key.** The key goes into an environment variable named `ANTHROPIC_API_KEY`.

```python
import os
os.environ["ANTHROPIC_API_KEY"] = "YOUR Claude API KEY"
```

**3. Create the two models.** The `Anthropic` class in `llama_index.llms.anthropic` wraps Claude, and the model ID `claude-opus-5-5` selects Claude Opus 5.5. Embeddings come from `BAAI/bge-base-en-v1.5` through `HuggingFaceEmbedding`.

```python
from llama_index.embeddings.huggingface import HuggingFaceEmbedding
from llama_index.llms.anthropic import Anthropic

llm = Anthropic(model="claude-opus-5-5")
embed_model = HuggingFaceEmbedding(model_name="BAAI/bge-base-en-v1.5")
```

**4. Register both models in `Settings`.** This LlamaIndex configuration object also holds the chunk size, which the recipe sets to 512.

```python
from llama_index.core import Settings

Settings.llm = llm
Settings.embed_model = embed_model
Settings.chunk_size = 512
```

After step 4, the recipe never hands `llm` or `embed_model` to another call. Its later code builds indexes and query engines with no model arguments, so these three assignments are the only place where the models and the chunk size are specified.